**Design note: why the MCP sampling `ToolChoice` has a single field**

SEP-1577 (Sampling With Tools, created 2025-09-30) let Model Context Protocol servers send tool definitions in a `sampling/createMessage` request, the call by which a server asks the client for a model response. The proposal is Final and records the design as accepted; later protocol changes appear only in the current specification.

Two optional parameters were added to `CreateMessageRequest.params`:

```typescript
tools?: Tool[]          // the existing MCP Tool type
toolChoice?: ToolChoice // new

interface ToolChoice {
  mode?: "auto" | "required" | "none";
}
```

*The flag that was considered.* The draft also had `disable_parallel_tool_use?: boolean`. The authors compared two ways of turning off parallel tool calls. OpenAI's API uses a top-level parameter, `parallel_tool_calls: false`, and Anthropic's API uses `tool_choice.disable_parallel_tool_use: true`. The Anthropic form was preferred because an unset flag counts as false, which leaves parallel calls allowed.

*Why it was dropped.* An update on Nov 10 removed the flag. At that time the Gemini API offered no means of disabling parallel tool calls. With the flag kept, the outcome would have been either unexpected multiple tool calls or, depending on the implementation, unexpected failures and costly retries until a single call was emitted. The plan was to bring the flag back once Gemini supported it in some way.

*The meaning of `"none"`.* On this point the preference went to OpenAI. In that API, `tools: [$Foo], tool_choice: "none"` forbids every tool call. The proposal described the Anthropic API differently, stating that `tools: [$Foo], tool_choice: {mode: "none"}` may still call `Foo`. For sampling, the strict prohibition was the preferred behaviour.